`previewFormat: "html"` is the Claude Agent SDK setting that turns on HTML previews for `AskUserQuestion`, the tool Claude uses to ask clarifying questions. In TypeScript it goes inside the `toolConfig` option passed to `query()`:

```ts
toolConfig: { askUserQuestion: { previewFormat: "html" } }
```

Setting it adds a `preview` field, read as `opt.preview`, to the question's options. When the setting is absent, an option carries only `label` and `description`.